# Decision guide: which spend limit activity answers your question?

The Compliance API activity feed (`GET /v1/compliance/activities`) tracks two kinds of spend limit under similar names. Decide first which product the limit governs.

**Claude Code spend limits** use the prefix `workspace_member_spend_limit_`. The `_created` and `_deleted` activities cover both per-member limits and workspace-default limits, while `_updated` covers per-member limits.

**Workspace-level API spend limits** use the prefix `workspace_spend_limit_`, again with `_created`, `_updated` and `_deleted`.

| You want to know | Activity type |
|---|---|
| When a Claude Code limit was set for one member or as the workspace default | `workspace_member_spend_limit_created` |
| When such a Claude Code limit was removed | `workspace_member_spend_limit_deleted` |
| When a workspace received an API spend limit | `workspace_spend_limit_created` |
| When the amount of a workspace's API spend limit changed | `workspace_spend_limit_updated` |
| When the recipients of a workspace's spend limit alert emails changed | `workspace_spend_limit_alert_emails_updated` |

## Reading the result

On `workspace_member_spend_limit_created`, look at the optional `account_id`. It is the tagged ID of the user, and it is null when the limit is the workspace-wide default. The word "member" in the type name therefore does not mean that a single person was affected.

`workspace_member_spend_limit_deleted` may carry `account_id`, `spend_limit_id` and `workspace_id`.

`workspace_spend_limit_created` may carry `limit_action`, `limit_usd`, `request_source`, `tagged_spend_limit_id` and `workspace_id`.

`workspace_spend_limit_alert_emails_updated` shares the workspace prefix but concerns recipients rather than amounts. It has an optional `alert_emails` array of strings and an optional `workspace_id`.